**My file came out empty after a replacement**

*So this was a fun one: my Python handler for Claude's text editor tool threw an encoding error while saving a `str_replace` edit, and the file ended up blank. How do I stop that?*

Pass `errors="replace"` when you open the file for writing. In a handler for the text editor tool (`str_replace_based_edit_tool`), an error during that write would leave the file empty, so the write should tolerate invalid Unicode:

```python
new_content = content.replace(old_text, new_text)
with open(file_path, "w", encoding="utf-8", errors="replace") as f:
    f.write(new_content)
```

Here `content` is the file's text as read earlier, and `old_text` and `new_text` are the strings from Claude's command. With this setting, invalid Unicode is written as `?` and the rest of the content is saved. A backup taken before the edit also lets you recover the original.